**Handling permissions on custom tool calls**

*An `agent.custom_tool_use` event came in. Do I just run the tool and reply?*

Check `event.evaluated_permission` first. In Claude Managed Agents (beta), run the tool on `allow`. On `ask`, send your decision as a `user.tool_confirmation` before anything else, and run the tool only if it was approved. For any other value, don't run it. Output goes back in a `user.custom_tool_result`. In this Python code, `approved_by_user` and `call_tool` are your own functions.

```python
match event.evaluated_permission:
    case "allow":
        allowed = True
    case "ask":
        allowed = approved_by_user(event.name, event.input)
        client.beta.sessions.events.send(session_id, events=[{
            "type": "user.tool_confirmation",
            "tool_use_id": event.id,
            "result": "allow" if allowed else "deny",
        }])
    case _:
        allowed = False
if allowed:
    result = call_tool(event.name, event.input)
    client.beta.sessions.events.send(session_id, events=[{
        "type": "user.custom_tool_result",
        "custom_tool_use_id": event.id,
        "content": [{"type": "text", "text": result}],
    }])
```

The ID field differs: `tool_use_id` for the confirmation, `custom_tool_use_id` for the result.